**Q: I recently became the admin for our Claude Enterprise organization, and I'd like to see which connectors we have and which ones people have been asking for. I heard the Admin API can even show me who made each request. Is that right?**

Yes, that's right. The connector endpoints in Claude's Admin API list your organization's connectors, and they also list its connector requests, including who asked for each one. Anthropic announced this capability in the Claude changelog on December 9, 2026.

Check your eligibility before you build on it: the endpoints are in beta on Enterprise plans, and HIPAA organizations aren't included. Listing is a read, so it accepts the `read:connectors`, `read:org_audit`, or `read:compliance_org_data` scope.